**Briefing: Results Gradial Reported with Claude Opus 4.7**

**Subject.** Gradial is a startup whose AI agents execute marketing operations for enterprise teams. The figures below come from Anthropic's customer case study of the company.

**Bulk work.** Bulk component update operations that used to take 300+ hours could be completed in less than 10 hours, with perfect accuracy.

**Campaign speed.** First-pass accuracy refers to output being right on the first attempt. When it rose, content passed governance checks faster, which translated to higher throughput and 90%+ faster time-to-live for campaigns. For one technology customer, campaign execution time was 90% faster with Gradial using Claude Opus 4.7. Co-founder and CEO Doug Tallmadge said, "Improvements in first-pass accuracy on content operations tasks can automate work that would otherwise require hundreds of hours of effort and QA."

**Complexity ceiling.** Some enterprise environments previously required heavy manual support: those with hundreds of component types, conditional brand rules across business units, and highly custom CMS architectures. The case study says these came within reach of agentic automation. As Claude's reasoning improved with Opus 4.6 and Opus 4.7, Tallmadge said, "Workloads that weren't feasible previously became possible." He continued, "The better the model's reasoning, the more complex the tasks we can automate."

**Internal operations.** Gradial also changed how it runs as a company. Claude Code shifted how the engineering team works, and Cowork carried that same capability to the rest of the organization. Sales and marketing staff adopted Claude for work ranging from understanding product issues to tracking a rapidly growing customer base. Tallmadge said, "When you're scaling as fast as we are, having that kind of capability across every team is a force multiplier."